**Where `headers` and `headersHelper` output is sent**

The `headers` of a managed MCP server entry, and the output of its `headersHelper`, go only to the scheme, host and port of the entry's `url` in Claude Desktop 18.35363.0 or later. Naming another server in `oauth` doesn't extend them to that server. When another origin responds with `401` or `403`, the `main.log` file on the user's device names the headers that were left out. The operator has two fixes: move sign-in to the MCP server's origin, or make the other origin accept sign-in requests that lack those headers.